**Create Invite and List Invites (Claude API, beta)**

Create Invite and List Invites are two endpoints in the Claude API beta reference that share one path and differ by HTTP method:

```
POST /v1/organizations/invites
GET  /v1/organizations/invites
```

Create Invite, the `POST` form, invites a user to join the organization by email. List Invites, the `GET` form, lists the organization's invites.